# Code review: a Python handler for `computer_toolset_20260801`

The change below adds the computer use tool, which lets Claude drive a desktop, to a Python service on the Claude API. `run_on_desktop` is the team's own function.

```python
response = client.messages.create(
    model="claude-opus-5-5",
    max_tokens=1024,
    tools=[{"type": "computer_toolset_20260801"}],
    messages=[{"role": "user", "content": "Save a picture of a cat to my desktop."}],
)

calls = [b for b in response.content if b.type == "tool_use"]
run_on_desktop(calls[0])
```

**Approved: the tool version.** Claude Opus 5.5 on the Claude API takes only this toolset. Declaring `computer_20251124` or `computer_20250124` for it would produce a 400 error.

**Blocking: only the first call runs.** A turn often holds several `tool_use` blocks, which is called a batch action. A `left_click` followed by a `screenshot` is one example. Loop over `calls` in order and send back one `tool_result` block for each. Dispatch on the block's `name`, which is the member tool, and use `"toolset_name": "computer"` to recognize blocks that belong to this toolset.

**Blocking: no confirmation step.** As written, `run_on_desktop` executes anything. A person should approve actions with meaningful real-world consequences, and anything needing affirmative consent, such as agreeing to terms of service, accepting cookies, or completing a financial transaction.

**Suggestion: consider the SDK class.** The Python SDK, like the TypeScript SDK, has a computer toolset class for `computer_toolset_20260801`. It is in beta, and it is the recommended starting point along with partner integrations. Handling the calls by hand remains a valid path if the team prefers it.